Three sentences is the ceiling for summarizing how a social studies lesson has been tiered. In that one paragraph go the overall approach, the entry point for source complexity, the main type of scaffold, and the essential question that all tiers share, with any standard named by its code and a gist no longer than 10 words. The learning objective itself does not change between tiers and is carried over from the original lesson. These rules govern the Learning Objective and Differentiation Overview parts of the teacher plan in the `k12-lesson-differentiation` skill from Anthropic's k12-teacher-skills repository.